Effort levels are respected strictly by Claude Opus 4.8, especially the lower ones. (Effort is the parameter that tunes intelligence against token spend.) Set to `low` or `medium`, the model limits its work to what was asked and does not go beyond the request. Latency and cost benefit from this. The trade-off is some risk of under-thinking when a moderately complex task runs at `low`.